**Q: Everlaw in the Claude marketplace lists just one search tool, correct?**

No, the Everlaw listing in the Claude marketplace on claude.com names three tools under its "Tools" heading:

- `GetProjectSearchResult`
- `PostProjectSearch`
- `GetProjectBinders`

Two of the three have "Search" in their names, `PostProjectSearch` and `GetProjectSearchResult`, while the third, `GetProjectBinders`, refers to binders. All three names include the word "Project". They belong to the Everlaw integration, which the listing describes as a way to search and explore your Everlaw database in Claude.